While filling in a capacity spreadsheet for a materials-science literature tool, an engineer copies the Claude Fable per-minute numbers into the row for Claude Mythos 5.2, assuming that the two families are counted together.

That row is wrong. On the Claude API, the rate limits listed for Claude Fable 5.2 and for the Claude Fable 5.1 and Fable 5 group do not cover Claude Mythos 5.2, Claude Mythos 5.1, or Claude Mythos 5. Those three Mythos models share their own set of limits.

The spreadsheet needs one combined row for all three Mythos models, separate from the Fable rows. Spreading work between Claude Mythos 5.2 and Claude Mythos 5.1 uses that same shared set. To see the organization's current limits, the engineer can open the Rate limits page in the Claude Console (`platform.claude.com/spending/rate-limits`).